The head of a clinical research group wants to recommend one AI course to the whole team. His people include a pathologist who has never opened a chatbot, two bioinformaticians and a technician who spends every day at the bench. He worries that a course will either assume too much or be pitched at a different profession.

Claude Academy offers AI Fluency for Scientists (beta) for this audience. The course is aimed at working scientists in the life sciences, whether their work is at the bench, computational or clinical, which covers everyone on his list. It asks for no prior AI experience, so the pathologist can begin without preparation. He can send the same course to the full group without sorting people by how much they already know about AI.